Flexpa, a health records connector in the Claude marketplace, makes two statements in its listing about the user's control over their data. The first is that Flexpa never writes to the user's health record. The second is that the user can revoke access at any time. In the listing's words: "Flexpa never writes to your record, and you can revoke access at any time."